After a morning of phone screens, a recruiter has three chores left: record her impressions of one applicant, advance another to the next round, and write to a third. She is already talking with Claude about the week's hiring numbers and would prefer to finish the chores there.

The Ashby plugin for Claude, listed in the Claude marketplace, supports reading and acting alike. It connects Claude to Ashby, an applicant tracking system, and its listing says: "Ask questions, dig into hiring data, and take action by adding notes, moving stages, or sending emails directly from the conversation."

Her chores match the three actions named there. Recording impressions is adding a note, advancing an applicant is moving a stage, and writing to the third person is sending an email. With Ashby connected, she can request each in the same conversation where she asks about hiring data.